**Q: I'm running a lunchtime talk on prompt writing as a skill, and I don't want it to be only Claude tips. Does Anthropic have something broader I can assign as reading?**

Assign the blog post on "best practices for prompt engineering," found at https://claude.com/blog/best-practices-for-prompt-engineering. Anthropic points to it for general prompt engineering craft that goes beyond Claude-specific techniques, which matches the scope of your talk.

For attendees who then want to work with Claude in particular, add the "Prompting best practices" page in the Claude Platform documentation. That page is the living reference for techniques such as XML structuring, role prompting, thinking, and prompt chaining, and it has the model-specific tuning guidance for Claude's latest models.